**Briefing: The Numbers Behind Pulpit AI**

Pulpit AI uses Claude, Anthropic's AI model, to turn pastors' sermons into content. Anthropic's case study of the company contains figures at three scales: the single church, the business and the world. Each is given here with the person or document that claims it.

**The single church.** Founder and CEO Michael Whittle puts the average church at about 100 people, with a staff of just one pastor and an admin. By his account, pastors spend 30 hours a week preaching to 100 people and lack the means to extend the reach of that message. This is the problem that Pulpit AI addresses.

**The business.** The case study reports a 200% increase in Pulpit AI's customer base within three months of the Claude integration. It attributes that growth to the cost reduction that followed the switch to Claude Sonnet, an overnight drop that Whittle put at 80%.

**The world.** Whittle also gave figures for preaching globally when speaking about the company's continued work with Anthropic: "We're excited to continue our partnership with Anthropic to help pastors connect with their congregations. With 5 million sermons delivered worldwide to 2 billion Christians every week, the impact is enormous!"

The 5 million and 2 billion figures describe sermons and Christians worldwide each week. They are Whittle's measure of the scale of impact, and they are separate from the 200% figure, which describes Pulpit AI's own customer growth.